Posting text into a Zoom channel through the Team Chat API takes two pieces of information in the smallest case: what to say and which channel receives it. The destination has to be a channel that the authenticated user can access, a condition listed among the common pitfalls in the team-chat skill of the Zoom plugin, a partner-built Claude plugin. In that skill's minimal payload, the text goes in `message` and the channel ID goes in `to_channel`:

```json
{
  "message": "Hello from my integration",
  "to_channel": "CHANNEL_ID"
}
```